Four tool names that each contain `workday_plugin` make up the tool list of one Claude marketplace connector. Three are "send" tools: `send_query_to_workday_plugin`, `send_action_to_workday_plugin` and `send_a2ui_action_to_workday_plugin`. The fourth is `get_workday_plugin_run_status`. All of them belong to Sana from Workday, the plugin that connects Claude to Sana and lets enabled agents complete supported actions in Workday.